**Q: In our logs I see two Claude API failures that both mention effort and disabled thinking. Is that one bug worded two ways?**

They are different 400 `invalid_request_error` responses with different causes.

The first says a level "is not supported when thinking is disabled on this model". It means the request asked for `xhigh` or `max` effort with thinking off, on Claude Opus 5, Claude Sonnet 5.5 or Claude Haiku 5.5. Lowering effort to `high` clears it.

The second says "effort cannot change when thinking is disabled on this model". It comes from a per-message effort change, where a message in the conversation sets a level other than the one already in effect. Removing that change clears it.

One fix covers both: use adaptive thinking, by omitting `thinking` or sending `{"type": "adaptive"}`.